The macOS root volume is read-only, which stops `mkdir` from creating `/workspace` for a self-hosted worker in Claude Managed Agents (beta). Give the worker a working directory that you can write to, such as a `workspace` directory in your home directory. For the `ant` CLI worker, the directory must exist before the worker starts. Memory stores on macOS require preparing the macOS host first.

```bash
mkdir -p "$HOME/workspace"
ant beta:worker poll --workdir "$HOME/workspace"
```